**A cleanup script that asks "Are you sure?"**

Hassan administers a few staging servers. His cleanup script asks for confirmation before removing old deployments, and he is tempted to launch it from inside Claude Code with the `!` prefix, as he does for quick commands like `! ls -la`.

A separate terminal is the right place for that script. The `!` prefix starts shell mode, which runs a command directly without going through Claude, but Hassan can't type into a shell mode command while it runs in the Claude Code CLI. The script's question would never get his answer.

The command does not necessarily wait, either. Without input, it might continue with an empty password or with its default answer, and that default can be yes. Any command that asks for a password or a confirmation should run outside Claude Code's shell mode.